**When `mcp_tool_listing` blocks appear, and how many**

`mcp_tool_listing` blocks show up in Messages API responses from the MCP connector (beta) under `mcp-client-2026-09-15` or `mcp-client-2026-11-21`, the two headers that support pinned tool lists. Their count equals the number of Model Context Protocol (MCP) servers that the API asked for tools while producing that response, one block each. They are placed ahead of all other content. Code that reads the response should therefore test each block's `type` and should not assume that `content[0]` is the reply.